A developer who needs a different workspace, or a different organization, can't get there in Claude's `ant` CLI simply by repeating the same sign-in. One option is to change the stored organization or workspace and then run `ant auth login` again. The other is to begin fresh with a sign-in stored under a name not used before. Both follow from where the CLI keeps those two settings for later sign-ins: in the profile, which `--profile` names.

```bash
# A new profile for another organization or workspace:
ant auth login --profile work
```